**Questions and Answers: Exam and Bar Study in the Law Student Plugin**

*Which skills come with the plugin?*
The Claude marketplace page for Law Student lists bar-prep-questions, case-brief, cold-call-prep, cold-start-interview, customize and exam-forecast.

*What does exam-forecast look for?*
It works from past exams set by the same professor and surfaces four kinds of pattern: how subjects are weighted, which issue-spot traps recur, which types of hypo (hypothetical) the professor favors, and how policy is mixed with doctrine. It then forecasts the likely emphases.

*What kind of practice does bar-prep-questions give?*
The questions are either MBE (Multistate Bar Examination) questions or essays. They target two things about the student: weak subjects and bar jurisdiction. The skill is meant for use when a student says something like "practice essay", "MBE questions" or "bar prep".

*How do the patterns in these two skills differ?*
In exam-forecast, the patterns are the professor's, drawn from earlier exams. In bar-prep-questions, they are the student's own, since the skill tracks missed questions and returns to the patterns that they show.

*Must a student repeat the setup interview to change a preference?*
No. The customize skill guides a student through changing one thing in the law-student study profile, such as outline preferences, learning style or current classes, without re-running the whole cold-start interview.